When a user of the Claude API says "fable 5" or "mythos 5", with no ".1" or ".2" attached, the request names an older version that remains in service. The matching identifiers are `claude-fable-5` for Claude Fable 5 and `claude-mythos-5` for Claude Mythos 5. If the code being written is new, `claude-fable-5-2` (Claude Fable 5.2) is the recommended pick over either of them.